**Q: In Claude Desktop on third-party (3P), can a Chat inside a project see my personal memory notes? And can I make Claude forget something?**

A: From Claude Desktop 20.10192.0, projects share memory by default. In a conversation inside a project, Claude can read your user memory but can't change it. The reverse also holds: in a conversation outside a project, Claude can read the projects' memory without being able to change it. Memory isn't used outside a project in Claude for Government.

Forgetting needs Claude Desktop 20.12914.0 or later. When you ask Claude to forget something, it can delete a note, provided the note is one it can update from that conversation. A chat inside a project can therefore delete that project's notes, but not your user memory, which it only reads.